**What exactly is the inner `for await` iterating over when I stream a Claude tool runner, the whole conversation or one step?**

One step. With `client.beta.messages.toolRunner` and `stream: true` in the TypeScript SDK, the outer loop yields one `messageStream` per runner iteration, and the inner loop walks that iteration's events. Two kinds of `content_block_delta` are worth separating: `text_delta` carries answer text in `event.delta.text`, and `input_json_delta` carries a piece of tool input in `event.delta.partial_json`.

```typescript
for await (const messageStream of runner) {
  for await (const event of messageStream) {
    if (event.type === "content_block_delta") {
      if (event.delta.type === "text_delta") process.stdout.write(event.delta.text);
      if (event.delta.type === "input_json_delta") process.stdout.write(event.delta.partial_json);
    }
  }
}
```

Tool fragments arrive as they are generated when the tool sets `eager_input_streaming: true`; otherwise they come in one burst at the end.